**`defer_loading: true` for tools needed later**

`defer_loading: true` marks a tool in a Claude API request as deferred, leaving tool search to load it inline. It is the cache-safe alternative to adding a tool in the middle of a conversation. A later addition, such as prepending the tool to the tools array, breaks the prompt cache. The tool should therefore be declared with this setting from the first request onward:

```
defer_loading: true
```